# Feasibility Verdicts: Five Plugin Automation Proposals

Each proposal below was assessed against what the Plugins API supports.

**"Manage plugins for our Claude Console organization by script." Rejected.** The Plugins API is for Claude Enterprise organizations. Claude Platform (Claude Console) organizations cannot use it, and neither can organizations with HIPAA readiness enabled.

**"Run the plugin lifecycle of our Claude Enterprise organization from our own tooling." Approved.** The API inventories plugins, publishes plugins and new versions from the organization's pipelines, chooses the version members are served, controls who can use each plugin, and downloads files for review.

**"Create and tear down marketplaces on demand." Rejected.** A plugin marketplace is created, connected to a repository and deleted in claude.ai. The API can find a marketplace's ID with `GET /v1/organizations/plugin_marketplaces` and look one up with `GET /v1/organizations/plugin_marketplaces/{marketplace_id}`.

**"Check a Git marketplace before an administrator connects it." Approved.** Two endpoints check marketplace content in advance: `POST /v1/organizations/plugin_marketplaces/validate_repository` and `POST /v1/organizations/plugin_marketplaces/validate_archive`. The connection itself is still made in claude.ai.

**"Nightly, delete any inventoried plugin that is missing from our build records." Returned for redesign.** The proposal assumes that the inventory mirrors pipeline uploads. Members and administrators can add plugins in claude.ai, so an entry with no build record may be entirely legitimate. The inventory is also narrower in one respect: plugins that Anthropic publishes are not listed. A revised job should report unmatched plugins to a person and leave deletion to them.